Kwame maintains an agent that drafts match previews for a local football site. Wanting it to stop opening web pages for a while, he switches off every place a link could come from: messages from users, results of his custom tools, and earlier searches and fetches. The API refuses the configuration.

The refusal follows a rule in the Claude Managed Agents beta API. `BetaManagedAgentsWebFetchURLSourcesParams` sets which sources contribute URLs the web_fetch tool may fetch, with each of its three keys narrowing one source when web_fetch is limited to URLs the conversation has already shown the model. Setting all three keys to "none" is rejected. The string "none" means `{"type": "none"}`, so writing the object form expresses the same setting. To get past this rule, Kwame must leave at least one key at something other than "none", such as the default, "all".